`autoModeClassifierModel` (the Auto mode classifier model) and `enforceConsoleSignInOrgList` (which enforces Required organization for Claude Console sign-in) had a side effect in Claude Desktop v5.11492.0 (2026-11-12). A device profile containing either key replaced the settings made in Setup, and it did so on that version too, not only on older ones. The release's other three keys behaved differently: a profile holding only `remoteFileDownloads` (beta), `builtinBrowserClientCertificateHosts` or `deploymentLogo` left the Setup settings in place.